**Token check or setup review? Start with your platform**

Before changing anything after a denied flagged message read, identify the platform you run on. Organizations on Claude Platform should examine their access token for flagged messages and, if they have an IP allowlist, confirm that the request came from an allowed address. Those on Claude Models on Google Cloud (Anthropic managed) or Claude Platform on AWS should walk through the Safety Cases API's "Get access" instructions again, step by step. Both routes address the same symptom, a 403 error on a message read.